**Five roles a retailer needs to steer AI change**

Someone has to remove organizational obstacles, which falls to the CEO or another C-suite sponsor. Operational realities are understood by functional leaders, and implementation requirements by technology executives. Tracking ROI and managing budgets belongs to finance representatives, while legal or compliance leaders establish governance frameworks. Together these five kinds of members make up the AI steering committee that Anthropic's Enterprise AI Transformation Guide for Retail says successful change management begins with.